**Choosing between a quick and a multi-agent pull request review**

Two kinds of pull request review had separate commands in Claude Code as of version 2.1.202 (July 6, 2026). A review carried out by multiple agents, at an effort level the user picks, was run with `/code-review <level> <pr#>`. A quick review done in one pass was run with `/review <pr>`, which that release changed back to its fast single-pass behavior.